**Q: My Claude computer use handler clicks a menu, then moves straight on before the app has reacted. How do people deal with slow UIs?**

Pause briefly after the action. With Claude's computer use tool, your application executes each click, so timing is in your hands, and some applications need a moment to respond. A small wrapper gives the interface time to update before you continue. In Python:

```python
import time

def click_and_wait(x, y, wait_time=0.5):
    click_at(x, y)
    time.sleep(wait_time)  # Allow UI to update
```

Here `click_at` stands for your own function that performs the click. The default wait is half a second, and `wait_time` is a parameter, so you can pass another value for a particular action.